At the hardware company where Benedikt works, outbound SSH is closed and only web traffic gets through. He wants to add plugins to Claude Code from the official Anthropic marketplace.

Claude Code needs `github.com` to clone GitHub-hosted plugin marketplaces and plugins, the official Anthropic marketplace included, over HTTPS or SSH. With that host allowlisted, Benedikt can have GitHub `owner/repo` sources cloned over HTTPS only, by setting this before launch:

```bash
export CLAUDE_CODE_PLUGIN_PREFER_HTTPS=1
```

His network team asks whether `api.github.com` must be opened too. That host is optional. Claude Code uses it for PR review status and for auto mode's repository visibility check on `github.com` repositories. If it stays blocked, Claude Code runs without these checks.